**`maxBudgetUsd` and `max_budget_usd`: what counts against the budget**

`maxBudgetUsd` in the TypeScript Claude Agent SDK, or `max_budget_usd` in the Python SDK, counts only the spend of the `query()` call itself. When the call resumes an earlier session, the totals restored from that session aren't charged against the budget, even though they do appear in the result message's `total_cost_usd`. A `/clear` sent by the app during the call, as can happen in streaming input mode where one call carries multiple user turns, starts the budget over.